# Code review: a Claude Code tracing script

A teammate wants to debug tool calls with Claude Code's beta tracing and submitted this:

```bash
export CLAUDE_CODE_ENABLE_TELEMETRY=1
export OTEL_TRACES_EXPORTER=otlp
export OTEL_EXPORTER_OTLP_PROTOCOL=grpc
export OTEL_EXPORTER_OTLP_TRACES_ENDPOINT=http://localhost:4318/v1/traces
export OTEL_TRACES_EXPORT_INTERVAL=10
```

**The beta switch is missing.** General telemetry alone produces no spans. Add `CLAUDE_CODE_ENHANCED_TELEMETRY_BETA=1`, or its accepted alias `ENABLE_ENHANCED_TELEMETRY_BETA`. The exporter line is fine; it could also list several types separated by commas.

**State the traces protocol if it differs.** The traces endpoint variable takes precedence over `OTEL_EXPORTER_OTLP_ENDPOINT`, but the protocol here still comes from the shared `grpc` value. If this collector expects HTTP, set `OTEL_EXPORTER_OTLP_TRACES_PROTOCOL`, which accepts `grpc`, `http/json` or `http/protobuf` and overrides the shared protocol. Headers behave differently: `OTEL_EXPORTER_OTLP_TRACES_HEADERS` is combined with `OTEL_EXPORTER_OTLP_HEADERS`.

**The interval is in milliseconds.** For ten seconds, write `10000`. Omitting the line gives 5000.

**The spans will hide what you want to debug.** Prompt text, tool input details and tool content are redacted unless you opt in, with one variable for each.

The revised script:

```bash
export CLAUDE_CODE_ENABLE_TELEMETRY=1
export CLAUDE_CODE_ENHANCED_TELEMETRY_BETA=1
export OTEL_TRACES_EXPORTER=otlp
export OTEL_EXPORTER_OTLP_TRACES_PROTOCOL=http/protobuf
export OTEL_EXPORTER_OTLP_TRACES_ENDPOINT=http://localhost:4318/v1/traces
export OTEL_TRACES_EXPORT_INTERVAL=10000
export OTEL_LOG_USER_PROMPTS=1
export OTEL_LOG_TOOL_DETAILS=1
export OTEL_LOG_TOOL_CONTENT=1
```